**Prompting alone isn't enough: Sonnet 5.5 still goes quiet through long tool chains. Can my loop nudge it?**

Yes. Have your harness, the code that runs the tool loop, count how many tool-calling steps in a row gave the user neither text nor a progress update. Once the count reaches several steps (five is a reasonable example), add a one-turn reminder after the most recent tool results. Deliver it to Claude Sonnet 5.5 as a turn-scoped system message, a Claude API feature in beta. Wording like this works:

```text
The user hasn't heard from you in a while: say in a few words what you're doing, then continue.
```

If the turn remains silent after two or three reminders, stop sending them, since the model can read frequent harness text after tool results as possible prompt injection.